**Is Claude allowed to rearrange or shorten the table of contents when the clinical-trial-protocol skill drafts a protocol?**

It is instructed not to. Step 2 (Clinical Protocol Foundation) of the clinical-trial-protocol skill in anthropics/healthcare flags this point as "CRITICAL": Claude must extract the exact Table of Contents structure from the protocol template (lines 188-368) and include it verbatim in the generated protocol, placed after the title page. The subskill reinforces the rule with the heading "Table of Contents - Use the below table of contents exactly!" The prescribed table of contents opens with STATEMENT OF COMPLIANCE, ahead of the numbered entries that begin with 1 PROTOCOL SUMMARY and 2 INTRODUCTION.